**Building a dashboard over the session thread list. How do I tell advisor consultations apart from other threads, and should they count toward the cap?**

Check the thread's `agent` field. In Claude Managed Agents (beta), each consultation of the advisor, a model the primary thread asks for guidance, runs in its own thread, and that thread shows up in the session's thread list. Its `agent` takes the advisor form with whichever model you configured, and its `parent_thread_id` points to the primary thread. For an advisor set to Claude Opus 5.6, the `agent` value looks like this:

```json
{"type": "advisor", "model": "claude-opus-5-6"}
```

Leave these threads out of your capacity count, since the 25-child-thread limit doesn't apply to advisor threads. Amazon Bedrock doesn't offer advisor models.